# Worked example: reading a Get User response

Suppose a script has called the Claude API's Get User endpoint, `GET /v1/organizations/users/{user_id}`, which looks up one member of the organization by user ID. The endpoint returns an `OrganizationUser` object, and an example 200 response looks like this:

```json
{
  "id": "user_01WxYzAbCdEfGhJkMnPqRsTu",
  "added_at": "2024-10-30T23:58:27.427722Z",
  "email": "user@example.com",
  "name": "Jane Doe",
  "role": "admin",
  "type": "user"
}
```

Take the six fields in turn.

- `id` is `"user_01WxYzAbCdEfGhJkMnPqRsTu"`. In this example the ID begins with the prefix `user_`.
- `added_at` is a timestamp, here `"2024-10-30T23:58:27.427722Z"`. It is written as a string with a date, a time and fractional seconds.
- `email` is `"user@example.com"`.
- `name` is `"Jane Doe"`.
- `role` is `"admin"` for this member.
- `type` is `"user"`.

Two of these fields are easy to mix up. The word "user" appears as the value of `type`, while the member's role is found in `role`. A script that wants to know whether Jane Doe is an admin should read `role`, where it finds `"admin"`, and not `type`.

From this one response, the script could print a line such as "Jane Doe (user@example.com), role admin". Every part of that line comes from the `name`, `email` and `role` fields that the example `OrganizationUser` object shows.